Seven tools in one Claude legal research plugin are named for projects and insight grids. Project documents appear in two names, `get-project-documents-list` and `get-project-document-content`. Four names contain the term insight grid: `list-project-insight-grids`, `get-insight-grid-snapshot`, `calculate-insight-grid` and `query-insight-grid-cells`. The seventh, `select-project-or-grid`, mentions both a project and a grid. The plugin that lists them is Vasara, which searches case law and legislation across Lithuania and the EU.